An agent tracking down a bug might search with grep, change a line with edit and run a command with bash. In Claude Managed Agents, all three tools are built in, as are read, write, glob, web fetch and web search. Together they are known as the agent toolset, and the agent uses them in its sandbox. When that sandbox is an isolated Linux container on Anthropic-managed infrastructure, where the session's tools and code run, it is called a cloud sandbox.